To connect a monitoring tool, users of Anthropic's Engineering plugin from the knowledge-work-plugins repository have Datadog as the included MCP server. Those who run New Relic, Grafana or Splunk will find each named as another option, and the plugin accepts any MCP server in the same category. Plugin files do not depend on one of these four products, because they refer to the Monitoring category through the placeholder `~~monitoring`.